`usage.input_tokens` in a Claude API response does not give the full prompt size when prompt caching is in use. In the Claude Cookbook's multi-turn example (August 14, 2024, `claude-sonnet-4-5`), it was 3 on all four turns. The other roughly 187,000 tokens appeared under `cache_creation_input_tokens` for cache writes or `cache_read_input_tokens` for cache reads. The example collected the values from a Messages response with the Anthropic Python SDK:

```python
input_tokens = response.usage.input_tokens
input_tokens_cache_read = getattr(response.usage, "cache_read_input_tokens", "---")
input_tokens_cache_create = getattr(response.usage, "cache_creation_input_tokens", "---")
```